A tech lead wants AI help with more than typing functions; planning, reviews and accessibility fixes take up much of her team's week. Smartsheet's engineers covered that wider range by building a 9-agent SDLC template with Claude Code, where SDLC means software development life cycle. The template covers five areas: architecture planning, implementation, code review, merge request processing and accessibility remediation. Implementation is only one of them, and the rest are the stages around writing code. Drew Garner, Smartsheet's SVP of AI & Data Platform, described the change in which Claude Code became central as "a mental model shift from writing code to directing an AI team." The tech lead can compare those five areas with her own team's workload.